Memory is tight on the small server behind a live sports-commentary feed. It passes Claude's output straight along to viewers and never stores a finished commentary, yet the code uses a streaming call that assembles one every time.

The Anthropic TypeScript SDK has two ways to stream, and they differ on this point. `client.messages.stream(...)` is the helper version, with event handlers and an accumulated final message. `client.messages.create({ ..., stream: true })` returns only an async iterable of the stream's events. It uses less memory because it does not build up a final message object.

The commentary feed has no use for the final message, so `create` with `stream: true` fits, with a `for await` loop reading the events. A feature that needs handlers such as `.on("text", ...)` or the result of `finalMessage()` should keep using `client.messages.stream(...)`.